**Q:** How does Anthropic's Rust SDK organize its support for cloud platforms, and how do I tell what to turn on to use one?

**A:** In anthropic-sdk-rust, each cloud platform is a module under `platforms` with its own `Client`, and it sits behind a cargo feature, an optional part of the crate that you enable in your build. A maintainer lists the methods that a platform supports in the config of the repository's generator. Cargo features in this crate are additive, and the docs show the feature that each item needs, so an item's documentation tells you what to enable.